**Troubleshooting model calls after a provider change on self-hosted Claude Managed Agents**

These entries cover a self-hosted Claude Managed Agents server whose inference provider or model gateway settings have just changed.

**The log looks healthy, yet the first turn fails.** After a restart you saw something like `level=INFO msg="upstream credential resolved" provider=bedrock`. The message only establishes that a credential was found. Whether the account has the model enabled is a separate matter, and a missing model surfaces as a `session.error` on the first turn that needs it.

**A turn ends with `model_request_failed_error` under `oauth_exchange`.** This supplier gets short-lived gateway tokens from a callback that you build and an OAuth token endpoint. If either one fails, the turn closes with a `session.error` event of that type. The session itself is still usable. Search the server log for `credential supplier failed`, since that line holds the reason.

**Every model call triggers a new token request.** Check two things: whether the token endpoint's reply includes `expires_in`, and whether the token carries an `exp` claim. When both are absent, the server uses the token but doesn't keep it, so each model call asks for another.

**All turns fail through a gateway set in `ANTHROPIC_BASE_URL`.** Such a gateway might refuse the field or header for server-side fallback. If that is the cause, turn the feature off in the settings file:

```yaml
inference:
  model_fallback: false
```

**An app role was assigned, but the `azure` supplier's token doesn't reflect it.** The `azure` supplier obtains Microsoft Entra ID tokens issued to the server's own Azure identity, set up the same way as Entra ID for Microsoft Foundry. A role assigned while the server is running counts only once the server obtains another token. Assign any role that the gateway's app registration requires before starting the server.